In a tabletop role-playing companion, each game master uploads house rules for Claude, and the developer expects those rules to belong to that game master's session. Testing shows that the staging server's key lists all of them.

The uploads are custom Agent Skills (folders of instructions, scripts and resources), and this is how the Claude API scopes them. Access is decided by workspace. A custom Skill isn't tied to an end user, a conversation or a session. Any API key that can access the workspace can read, use and delete every custom Skill uploaded there, so the staging key could also remove a game master's rules.

The workspace is the isolation boundary for custom Skills. Rules that must stay apart from others go into a workspace of their own, reached only with keys scoped to that workspace.